The environment of the Sentry autofix quickstart (`managed-agents/sentry-autofix`), where its Claude Managed Agents sessions run, denies outbound network access with three exceptions: GitHub, package registries and the Sentry MCP server. The web tools are turned off. Among Sentry's tools, only those that read are enabled, along with Seer, Sentry's root cause analysis feature. The agent therefore can't resolve or reassign Sentry issues itself.